**Q: We merge into `develop`. How do I point `/ship` at it?**

Claude Code's `/ship` command handles another base branch, the branch that the pull request merges into, differently by host.

On GitLab, Bitbucket, and Azure DevOps, name the base in the command, and do so each time:

```text
/ship origin/develop
```

On GitHub, open the pull request yourself. Commit your work on a branch other than the default branch, run `git push -u origin <branch>` in your shell, and open the pull request against `develop` on GitHub. After that, type `/ship` at the Claude Code prompt, or `/steward` if Claude has already reviewed the change.